"Add custom extension" lets an Owner or Primary Owner of a Team or Enterprise plan upload a custom desktop extension for deployment across the organization in Claude Desktop. The button is at Organization settings > Connectors > Desktop. It opens a filepicker, where the Owner selects the .mcpb (MCP Bundle) file. The extension appears under Custom team extensions. Clicking "..." and then "Add to team" adds it to the desktop extension allowlist and enables it for the team.